The access tier summary in the Anthropic Cyber Defender Program Requirements (version 1.0, effective November 16, 2026) gives seven items for a Constrained Offering at the Specialized Access tier:

1. Customer data kept separate
2. Vulnerability management
3. Misuse logging and monitoring
4. A fallback if model access is suspended
5. A pen test before general availability
6. A written threat model
7. A formal review for productizing with Specialized Access capability, plus any added requirements Anthropic sends in writing

The table is only a summary. Organizations approved through the Cyber Verification Program remain bound by the full requirements.